**Q: My understanding is that the earnings-reviewer plugin's earnings update report gives risks a full two pages of their own. Is that right?**

No. In the report template of the earnings-analysis skill, part of the earnings-reviewer plugin in Anthropic's financial-services repository, the Risks Update is half a page. It sits within pages 6-7, the Updated Investment Thesis, alongside the assessment of each thesis pillar. The update is a brief assessment that answers two questions: whether any new risks have been identified, and whether existing risks have been mitigated or have worsened.

Pages 6-7 also embed 1-2 charts. The template lists Chart 7, which shows valuation vs. historical, and Chart 8, an estimate revision comparison.